**Q: `claude plugin list` prints `Version: unknown` for one of my Claude Code plugins. It comes from git. What does that mean?**

For a git-sourced plugin, Claude Code can use a commit as the plugin's version. `Version: unknown` can mean that Claude Code couldn't read that commit.

This applies to both git layouts. The plugin may live in its own repository, or it may sit inside a git-hosted marketplace, which is a catalog that Claude Code installs plugins from. Claude Code v2.1.302 or later clones in a format it can read the commit from, so the repair begins with `claude update` and continues with updating the marketplace and then the plugin.